The growth-pulse skill in Anthropic's Small Business plugin has Claude write its report in the exact structure of `reference/output_template.md`, including only sections with real data. Numbers lead and words follow, and every number carries its comparison. The specific campaign, product, channel or customer is named. Marketing vocabulary the owner doesn't use is avoided, so "top of funnel velocity" becomes "how many new leads came in and how fast." A section with nothing worth saying reads "No material change."